Go code that wanted to supply a config as its Claude API credential without triggering the SDK's logged warning had a quiet variant available in Anthropic Go SDK v1. That warning was removed in v2, which makes the plain `option.WithConfig` equivalent and sufficient. The quiet variant, `option.WithConfigQuiet`, is still present in v2, carries the same behavior, and is marked deprecated.